**Four assumptions that fail once tools run asynchronously**

Developers who move to async tools in Claude Managed Agents (beta, header `managed-agents-2026-04-01`) often bring expectations from turn-by-turn conversations. With async tools the agent's scripts and their tool calls stay open while other events flow, and these four expectations stop holding.

*"Every message I send gets a prompt, visible reply."* The agent can answer a `user.message` before its scripts finish, but it can also read it later, and the reply may wait for a script to give output. If that same response starts another script or a wait, the reply might never show up as an `agent.message` event. Code that blocks until a reply arrives can therefore wait on something that isn't coming.

*"The agent sees a result first and my system message second."* A `system.message` sent with a call's result can take effect before the agent reads the script's output. Wording such as "given the numbers above" may reach an agent that hasn't read those numbers.

*"Telling the agent to stop a script stops it."* A `user.message` can ask the agent to end part of the primary thread's work. The agent is able to list that thread's open scripts and end one, and the server then closes the open calls of that script. It might not do so. When a script must end, send `user.interrupt`.

*"A running thread needs nothing from me."* A call can be waiting on the client while its thread is `running`. After a dropped connection, the latest idle event might therefore omit calls that need an answer, and the client has to go through the calls in the event history.